**We're several rounds into improving our agent against its evals. The runs are getting expensive, and some "failures" look like bad labels. What do Anthropic's engineers do about this?**

On labels, Anthropic's forward deployed engineers say they often fix the ground truth as well as the agent. Their example is a case labeled "approve" that the agent correctly denied because the policy had changed last quarter. They also recommend versioned releases, so it is clear which version produced which result.

On cost, each round of this loop, called hillclimbing, runs every case plus the graders, and long agent runs add up. Teams may set a budget and stop rule beforehand, use a smaller subset for quick checks outside the loop, and save full runs for changes worth confirming.